A person who types "show me sales by region" often wants to look around in the data, and a list of numbers in a text reply leaves them writing another prompt for each further view. Clicking a region to drill down, hovering to see details and switching from one metric to another can all happen on an interactive map inside the conversation, with no new prompt. A Model Context Protocol (MCP) server delivers that kind of map as an MCP App, an HTML interface that the host displays in the chat.